Study records retention, according to the clinical-trial-protocol skill in Anthropic's `anthropics/life-sciences` repository, follows several rules. Per ICH-GCP, records are kept at least 2 years after the last approval of a marketing application, or longer per local regulations. For devices, 21 CFR 812.140 sets 2 years after the investigation is terminated or concluded. For drugs, 21 CFR 312.62 sets 2 years after marketing application approval or 2 years after the IND (investigational new drug application) is closed. The sponsor specifies the exact period, typically 15-25 years.